A developmental biology professor is reviewing three student proposals. The first student wants to work out which cell types make up spatially measured tissue, the second wants to follow how transcription changes over time, and the third wants to merge data produced on different technologies. The model selection guide in the scvi-tools skill of Anthropic's Bio-Research plugin names one model for each.

DestVI performs cell type deconvolution, separating spatial data into cell types, and its listed input is spatial data plus an scRNA (single-cell RNA) reference, so the first student needs that reference as well. RNA velocity is handled by veloVI, whose use case is transcriptional dynamics. Cross-technology data goes to sysVI for system-level batch correction. The students can find the workflows in `references/spatial_deconvolution.md`, `references/rna_velocity_velovi.md` and `references/batch_correction_sysvi.md` respectively.